**Q: I'm new here. I moved a file to another folder in my PR, and Claude commented that Approvals "did not run on this change". What do I do now?**

Follow the instructions in that comment first. Claude Approvals, the GitHub check that reports who still has to approve a pull request, runs from a policy whose rules cover certain paths. One cause of this comment is a pull request that moves a file into or out of those covered paths, which may be what your move did.

If so, make the move in two pull requests. One adds the file under its new name, and the other removes the old one. A move is only one possible cause, so read the whole comment before splitting your work.